**Q: The counterparty turns out to be based in a different state than we first thought. The demand letter drafted by the litigation-legal plugin should still be fine to send, right?**

Not necessarily, and it should be confirmed first. A draft from the `demand-draft` skill in Anthropic's claude-for-legal repository assumes the jurisdiction identified in the intake, along with the forum's settlement-communication rule: FRE 408 in federal, the state equivalent otherwise. The skill notes that legal rules, deadlines, fee-shifting and statutory hooks vary materially by jurisdiction. It warns that the draft may not apply as written if the facts touch a different forum, a different counterparty's home state or a choice-of-law question, and says to confirm before sending.